**I named my environment "my-dev-env". Is that name what goes in `environment_id` when starting a Claude Managed Agents session?**

No, the field takes the environment's ID. `client.beta.environments.create` returns an object whose `id` has the form `env_...`, and that value is what `client.beta.sessions.create` expects:

```typescript
console.log(environment.id); // env_...

const session = await client.beta.sessions.create({
  agent: { type: "agent", id: agent.id, version: agent.version },
  environment_id: environment.id,
});
```

In this TypeScript snippet, `environment` is the result of the earlier create call where you supplied `name: "my-dev-env"` and a `config`, and `agent` is the result of `client.beta.agents.create`. The `env_` prefix is a quick way to check that the variable you are passing holds an environment ID.